**Nano Banana 2 and fine print**

Nano Banana 2 (Gemini 2.5 Flash Image) routinely mishandles visible text on a product or in a scene, the QuickDesign skill in anthropics/claude-plugins-community warns. It drops engravings entirely, smears printed labels into illegible squiggles, and replaces logos with similar-but-wrong glyphs. The mitigation is to name the specific text in the prompt rather than say "preserve branding", for example:

```
"preserve the engraved 'OTTA 925' wordmark on the silver clasp exactly as in @Image2"
```

The skill says a validator service checks for dropped fine print, and a failing candidate should be retried with a sharper prompt.